An island ferry company hands Claude Fable 5 a detailed specification for a new ticketing system and lets it build over several days. The prompt says nothing about checking, and the developer's plan is to compare the result to the specification at the very end.

Long-run prompts for Claude Fable 5 should make self-verification explicit. Three things go into the instruction: how often to check, who checks (subagents, which are separate agents that the main one delegates to), and the standard (the specification). The recommended wording:

```text
Establish a method for checking your own work at an interval of [X] as you build. Run this every [X interval], verifying your work with subagents against the specification.
```

The developer replaces the placeholders with an interval that suits the project, such as each completed module. Subagents are named because fresh-context verifiers tend to outperform self-critique.